**Q: How do I load just a couple of folders from my GitHub repository into a Claude project? I haven't hooked up my GitHub account yet, if that matters.**

You can start without connecting first. When the account isn't linked, selecting **GitHub** sends you to GitHub to sign in before you carry on. The project must be private, that is, not shared with other people. From there:

1. Open the project and select **+** in its project knowledge section.
2. Select **GitHub**.
3. Search the repositories you can access, or paste a repository URL.
4. In the file browser, pick the files and folders Claude should read.
5. Select **Add files**.

Your selection is added to the project's knowledge, so choose only those two folders in step 4.